**Some prompts reached Claude without being inspected. How can I tell whether our security server or Anthropic was at fault?**

Read the reason on the Inference hooks record in your organization's Activity Feed. A request that proceeded because no verdict could be obtained carries one of three values:

- `endpoint_timeout`: the call to your AI security server timed out.
- `endpoint_error`: some other problem occurred while calling your server.
- `internal_error`: the failure was on Anthropic's side.

These records exist in Claude Enterprise only while **Enforce verdicts** is on and **Mode** is **Allow the request**. They also stop while the circuit breaker is tripped, since no per-request activities are recorded during a trip.